**`~/.claude/security/log.txt`**

`~/.claude/security/log.txt` is the file where the security-guidance plugin for Claude Code records its runtime diagnostics. Once installed, the plugin runs automatically and has Claude review its own code changes for common vulnerabilities, such as injection, unsafe deserialization and unsafe DOM APIs, and fix them in the same session. The log is the first thing to read when those reviews are not appearing. It lives under `~/.claude/security/`, the same directory where the plugin creates its Python virtual environment on first run.